**Q: Lost track of which agents I've set up in Claude Code. Any command to see them all?**

Claude Code 2.1.50, released on February 20, 2026, added a CLI command for exactly that:

```
claude agents
```

As introduced in that version, it listed all configured agents. It is a subcommand of the `claude` CLI, so you type it in your shell with `agents` after `claude`, and there is no leading slash as there is with commands like `/model`. Should your installation not recognize it, run `claude --version` and compare the result with 2.1.50, the release in which the command first appeared.